Member comments at a coworking space flow into a staff task board. The prompt lists three key names and asks Claude for JSON, yet `action_items` arrives as a paragraph one day and as a list of strings the next.

Bare key names say nothing about what each key holds. When JSON is requested through a prompt alone, describe every key inline:

```text
Analyze this feedback and output in JSON format with keys: "sentiment" (positive/negative/neutral), "key_issues" (list), and "action_items" (list of dicts with "team" and "task").
```

Three kinds of hint appear in that line. The categorical field `sentiment` gets its allowed values, `key_issues` is marked as a list, and `action_items` names the keys of its nested objects, so an entry looks like `{"team": "Product", "task": "..."}`. If the board requires JSON that follows a schema and needs no extra flexibility, use structured outputs instead.